**Q: I was going to shortlist the cheapest Claude models first and then see how accurate they are. My lead asked what our "accuracy floor" is. What does that mean, and am I doing this backward?**

Yes, reverse the order. In an eval for selecting a Claude model (a set of inputs with expected answers that every candidate runs on), the accuracy floor is the share of cases a model has to get right before you would ship it. Settle that number before you look at what any model costs, because a model that misses the floor is useless at any price, much like a ladder too short for the wall. Price then decides only among the models that clear the floor.